# Where the data sits as a workspace leaves its own S3 bucket

Leaving customer-owned storage under Enterprise Frontier Safeguards (EFS, a beta on Claude Platform) is easier to follow by tracking the data than by tracking the API calls. With an Amazon S3 bucket and the Admin API, the process has four stages, and their order is fixed.

**Stage 1: detach the bucket from each workspace.** Once `inference_data_privacy.safeguards_storage` has type `internal`, the workspace comes off EFS. The change isn't immediate, just as attaching a bucket isn't. After it takes effect, new Sealed Safety Data from that workspace goes to Anthropic-managed storage. The exception is a workspace that returns to Legacy Zero Data Retention (ZDR).

**Stage 2: keep the bucket while it drains.** The final detach moves the bucket to `draining`. Time alone never changes that status. Only attaching the bucket again or deleting its External Storage does.

**Stage 3: delete the External Storage.** This object is Anthropic's record of the bucket. The bucket and Anthropic's access to it must both stay in place until the delete finishes. An organization that can't delete the record talks to its Anthropic account team before touching access.

**Stage 4: remove Anthropic's access.** Access is removed by removing the bucket's IAM roles with whatever created them: CloudFormation, Terraform, or in-house tooling. This step erases nothing. Sealed Safety Data remains in the bucket until the organization deletes it. If the bucket holds Transcripts and Safety Cases, its lifecycle rules go on expiring those files until someone changes the rules.

One constraint begins as soon as a workspace has used the bucket: from then on, the bucket name, the KMS key, and the IAM roles should be treated as tied to the organization.